No-gap deployment is the way to change an MCP tunnel in Claude Enterprise on one Docker Compose host while that host keeps serving. You launch a second Compose project from the same directory, then stop the first. All four of these must be true: the tunnel is under its tunnel client limit; `docker-compose.yaml` defines only `setup`, `mcp-proxy` and `tunnel-client`; the file has no `name`, `networks`, `ports`, `container_name` or named volume; and your MCP servers don't use the first project's Docker network. If any is false, deploy with a gap.